Getting test coverage reported from a repository and uploaded to Codacy depends on knowing which testing frameworks and CI/CD pipelines are in use and where the coverage gaps lie. A Claude Code skill detects those three things and then adds whatever pieces are missing for generating and uploading coverage. It ships in the Codacy plugin as `setup-coverage`.